**Why bidders never see today's price**

Showing bidders what the plant pays now hands them all "the number to land just under." For that reason the incumbent's unit price, purchase order number and totals are confined to internal notes, and a request to include a target price is declined with an explanation. Four other items are also kept outside the delimiters of the sendable package: the list of candidate suppliers, the single-source finding, the list of missing items and the figures block. The rule comes from the supplier-quote-request skill of the Claude for Manufacturing plugin.